**Help at 3 a.m. that does not merge on its own**

Rachel leads an on-call rotation. When a page goes off at night, whoever is awake spends the first stretch digging through logs and hunting for the right runbook. She wants that legwork automated, but no code should land without a person agreeing to it.

The Claude Cookbook recipe "Build an SRE incident response agent with Claude Managed Agents" (April 2026) wires Claude into an on-call flow with that boundary. SRE stands for site reliability engineering. When an alert fires, the agent reads logs and runbooks, pinpoints the root cause, and opens a pull request (PR) with a fix. It then waits for human approval before merging. With this setup on Claude Managed Agents, Rachel's on-call engineer starts from a proposed cause and a fix PR, and the decision to merge stays with that engineer.